Noor's team ships software for the 12 tablets outside their meeting rooms. She wants Claude Code to install each new version through their MCP server, which it reaches at a URL. One tablet takes about a minute, so the 12-minute job outlasts the five minutes that Claude Code waits by default for a silent tool over HTTP.

A loop that sends a progress update after each part of the work fits this job. In the MCP Python SDK:

```python
from mcp.server.mcpserver import Context

@mcp.tool()
async def install_on_tablets(version: str, ctx: Context) -> str:
    """Install a software version on all 12 tablets."""
    for tablet in range(1, 13):  # tablets 1 to 12
        await install(version, tablet)  # takes about a minute
        await ctx.report_progress(tablet)  # send a progress update
    return "All 12 tablets have the new version."
```

The tool installs on one tablet, reports how many are done, and moves on. Each update restarts Claude Code's wait.